Feature parity with the first-party Claude API has exceptions on Claude Platform on AWS, and three of them affect how an application connects and runs. Code can't target OpenAI-compatible API endpoints, since none are available there. Fast mode can't be used either. An MCP server that isn't reachable over the public internet is unsupported as well, and the reason is that the platform currently lacks MCP tunnels.